**Frontify plugin: display, retrieval and export tools**

The Frontify plugin gives Claude users access to brand guidelines, assets and creative templates stored in Frontify. Its listing in the Claude marketplace includes seven tools for displaying, retrieving and exporting content:

```
frontify_display_assets
frontify_display_templates
frontify_get_assets_data
frontify_get_brand
frontify_generate_url
frontify_export_creative
frontify_cancel_creative_exports
```

Two names begin with `frontify_display_`, two begin with `frontify_get_`, one refers to generating a URL, and two refer to creative exports.